No SDK is installed on the build server at a furniture manufacturer, so an engineer uses curl in a shell script to pull the people in the company's Anthropic organization. The saved response never grows, even after a hiring wave.

The script makes a single request to the Admin API, Claude Platform's organization-management API under `https://api.anthropic.com/v1/organizations/*`:

```
GET /v1/organizations/users?limit=10
```

Raw HTTP returns one page per request. The remaining members come through cursor pagination, which means that the script itself must send follow-up requests to continue where the last page ended. The Admin API reference describes the cursor details. Each request carries the Admin API key in the `x-api-key` or `authorization: Bearer` header.

If the engineer can install an SDK release from August 26, 2026 on, the loop is handled there: in Python, `client.beta.organization.users.list(limit=10)` returns an iterator that auto-fetches more pages.